Very long conversations in the Claude Messages API may be summarized more than once when threshold compaction is enabled through the beta header `compact-2026-01-12` and the `compact_20260112` edit. If a history has been summarized three times, the third summary stands in for the content before it. To see the final state of the prompt, look at the last `compaction` block.